A museum's digital team lead created a smart report in Claude, and the developer who runs the museum's prompt-logging service went looking for the trail. She found the lead's typed request but none of the work that produced the finished report.

Her service is an AI security server for Inference hooks, the Claude Enterprise feature that sends governed requests to such a server for an allow or deny verdict before inference. For smart reports the boundary falls between input and construction. What a user types or uploads when creating a report is governed, so her rules apply there. The model calls Anthropic makes to build the organization's smart reports aren't governed requests and aren't sent to the endpoint.

The museum sees the results of those calls, but not their transcripts, so any rule about reports has to act on the user's input.